**Matching a plugin's MCP failure to its remedy**

When a Model Context Protocol (MCP) server is unavailable, a Claude Code plugin's commands should fall back to other behavior and tell the user, and the URL and configuration need checking. A failed MCP operation calls for input validation before the call, a clear message, and a look at rate limits and quotas. Faulty setup is caught through connectivity tests during development, JSON syntax validation and a check of required environment variables. Plugin-dev's mcp-integration skill names these three cases connection failures, tool call errors and configuration errors.